**One of our linked projects only holds buckets. Can we skip checking its Google data settings?**

*We serve Claude to our customers from Google Cloud and are preparing Enterprise Frontier Safeguards. I assumed only the project that calls Claude matters.*

The rule covers every project you linked. Before you enroll in Enterprise Frontier Safeguards (EFS, in beta, which Google Cloud calls Preview), Google's data retention setting and its data sharing setting must both be off for Claude models in each of those projects. Leaving either one on means Anthropic can retain that project's requests outside your bucket.

New projects start with both off and need no change. Organizations in the Cyber Verification Program ask their Anthropic account team before changing either setting.